Not every missing enum name in v13 of the Claude API C# SDK (API version `2026-10-21`) means the enum was deleted. Removal applies to required one-value properties, while an optional one, `BetaManagedAgentsGlobToolConfigParams.Type` for instance, still has its enum. Two of the surviving beta enums were renamed. Code that used `BetaPackagesType` in v12 should name `Anthropic.Models.Beta.Environments.Type`, and `BetaManagedAgentsBashToolConfigParamsType` should be changed to `Anthropic.Models.Beta.Agents.Type`.